**I've reconnected the extension and restarted both Claude Code and Google Chrome, and the connection still fails. Where is the config file that Claude Code installs for Chrome?**

That's the native messaging host configuration file, which Claude Code installs the first time you enable Chrome integration and Chrome reads on startup. Confirming that it exists is the next check when the Claude in Chrome extension still won't connect. For Google Chrome, the location depends on the operating system:

* **macOS**: `~/Library/Application Support/Google/Chrome/NativeMessagingHosts/com.anthropic.claude_code_browser_extension.json`
* **Linux**: `~/.config/google-chrome/NativeMessagingHosts/com.anthropic.claude_code_browser_extension.json`
* **Windows**: check `HKCU\Software\Google\Chrome\NativeMessagingHosts\` in the Windows Registry

These paths are for Google Chrome only. Microsoft Edge and other Chromium-based browsers use locations of their own.